The review request for sign-up from your connector (Signing in with Claude beta) is usually made once the OAuth app is **Active**, its **Who can link** setting reads **Any Claude user**, and no other review is open. An earlier connector request counts as an open review. If the app's status is **Testing**, publish it for review first. If it's limited to your organization, open it to other people. Also show the Claude sign-in button to everyone, because people who sign up through the **Continue with Claude** dialog box need it to sign in again.